The `/semester-handoff` skill in Anthropic's legal-clinic plugin states its own rationale: "Every semester, clinics lose their entire workforce and rebuild." According to the skill, without handoff memos case knowledge leaves with the student, and the case file and intake summary that the new student starts from are "never enough." It says two weeks are wasted re-learning the case. The client experiences this as a regression, with calls going unanswered and questions that were already answered being asked again.